No error warns you when a conversation loses its earlier reasoning on the way to `claude-fable-5-2` from `claude-opus-5-6`. The safe handling is to let reasoning-dependent conversations run to their end on Claude Opus 5.6. The opposite handoff, to Claude Opus 5.6 from Claude Fable 5.2, preserves the reasoning. The cause of the silent loss is that Claude Opus 5.6's thinking blocks can't be read by Claude Fable 5.2, so the API discards them.